# How to fix an auto mode classifier in Claude Code that is unavailable on every retry

Claude Code's auto mode uses a model to classify actions. If that model can't be reached, you see `<model> is temporarily unavailable, so auto mode cannot determine the safety of <tool> right now`. When the message returns each time you retry, work through these checks.

1. **Look at the parentheses.** From v2.1.229, Claude Code adds a failure category after `temporarily unavailable` when it can determine one: `(rate-limited)`, `(overloaded)`, `(server error)`, `(timed out)` or `(connection failed)`. A repeating `(timed out)` or `(connection failed)` means you should check your connection.

2. **Compare the named model with your override.** If the message names the model you set in `CLAUDE_CODE_AUTO_MODE_MODEL`, find out whether the API or cloud provider that your session runs on serves that model ID. If it doesn't, set the variable to an ID that the provider does serve, or remove it to get the default classifier model:

   ```bash
   unset CLAUDE_CODE_AUTO_MODE_MODEL
   ```

3. **On Amazon Bedrock, verify that your account can invoke the named model.** For standard Amazon Bedrock models, confirm that your IAM policy allows invoking it. For Mantle model IDs, contact your AWS account team.

4. **Consider your login token only on older versions.** A classifier request can fail because your OAuth token expired or another session rotated it. Claude Code handles this by refreshing the token and retrying the request once, so a routine expiry doesn't produce the message. Before v2.1.216, such a token failed each classifier request, and auto mode denied every checked action with this message until the token was refreshed.